**Masking chosen fields while both Zoom Cobrowse roles can draw**

Hiding only selected fields from the support agent is done in the Zoom Cobrowse SDK with a CSS selector, while two flags let the agent and the customer annotate. The Zoom plugin for Claude (partner-built, anthropics/knowledge-work-plugins) combines these in the full customer page of its Cobrowse get-started guide. There the selector is the sample class `.sensitive-field`, passed as `maskCssSelectors`, and the mask type that accompanies it is `"custom_input"`.

```javascript
allowAgentAnnotation: true,
allowCustomerAnnotation: true,
piiMask: { maskType: "custom_input", maskCssSelectors: ".sensitive-field" }
```